Getting an authorization `code` for Zoom MCP takes a sign-in by the Zoom user who should authorize the app. That user approves the scopes the app requests, and the `code` can then be copied out of the redirect URL. The process starts at Zoom's authorize endpoint, which the Zoom plugin's OAuth setup guide gives with placeholders for the client ID and redirect URI:

```
https://zoom.us/oauth/authorize?response_type=code&client_id=YOUR_CLIENT_ID&redirect_uri=YOUR_REDIRECT_URI
```